AWS, Google Cloud and Microsoft Entra ID each serve as identity providers for Workload Identity Federation, which exchanges a workload's signed JWT for a short-lived Claude API access token. The JWT comes from a different place on each:

- **AWS:** STS web identity tokens, or EKS projected service-account tokens
- **Google Cloud:** Google-signed identity tokens from the metadata server
- **Microsoft Entra ID:** Managed Identity through the Azure Instance Metadata Service (IMDS), or Entra Workload ID on AKS

Federation applies to workloads calling the Claude API directly, whereas a cloud platform's own Claude endpoint uses that platform's credentials.